Meetings, calls and conversations away from the desk can be captured on a Bota device and later searched, read and played back inside Claude, transcripts included. What links Claude to those device recordings is a plugin on the Claude marketplace, listed there under the name Bota.